**Q: I'm reading through the example Kubernetes skill in Anthropic's plugin-dev plugin and keep mixing up the workload types. Which kind does it say to use for which sort of app?**

The Kubernetes Operations skill in plugin-dev's advanced plugin example (the `enterprise-devops` sample in `anthropics/claude-plugins-official`) sorts workloads into three types.

- **Deployments** are for stateless applications. They offer rolling updates for zero-downtime deployments, rollback when a deployment fails, and replica management for scaling.
- **StatefulSets** are for stateful applications. They provide stable network identities, persistent storage, and ordered deployment and scaling.
- **DaemonSets** are for node-level services, and the skill's examples are log collectors, monitoring agents and network plugins.

By that scheme a stateless API is a Deployment, while a log collector belongs in a DaemonSet.